The `examples/managed-agents/coding-agent` directory in the `anthropics/terraform-provider-anthropic` GitHub repository renders a full Managed Agents session request body as a single output called `session_request`. Print it with:

```bash
terraform output -raw session_request
```

The printed body can be passed to the SDK's method for creating a session. This is useful because the Anthropic Terraform provider has no session resource.